`agents.create` in Claude Managed Agents (beta header `managed-agents-2026-04-01`) validates the advisor model, the more capable model that the agent consults mid-turn, at the moment the agent is saved. Two conditions apply. The model named in the advisor entry must be permitted as an advisor, and its pairing with the agent's own model must be one that the platform allows. An ineligible pairing produces a 400 error from `agents.create`, so the problem does not wait until runtime to appear.